About 4 inches is what a grid from −8 to 8 takes up when its cells are square and no smaller than a quarter inch. Related rules leave blank any figure that students will plot or mark on, stretch a number line they mark across most of the page, and keep drawings black on white for photocopying. They cover angles, circles, labelled shapes, clock faces, fraction bars, bar and line charts, grid or dot paper, number lines and coordinate planes, the figures that Anthropic's `k12-lesson-differentiation` skill has Claude draw with Python.